**What to set when an agent faces many-piece work**

Work that breaks into a large number of pieces, such as a review of hundreds of documents, is a fit for an agent that can write a program to coordinate many agents. In Claude Managed Agents you allow this through the agent's `multiagent` field:

```json
{
  "type": "multiagent_20261001",
  "workflows": {"type": "enabled"}
}
```

That value turns on dynamic workflows, a capability released on October 9, 2026. It is a beta feature and uses the `managed-agents-2026-04-01` beta header.